**Seeing the raw JSON from a LlamaIndex image-extraction run**

A block beginning with `> Raw output:` appeared in the Claude Cookbook LlamaIndex multi-modal notebook (March 8, 2024) as soon as its structured-output program was called. The text after that prefix was the JSON answer from the `AnthropicMultiModal` LLM, with a `fund` value and a `tickers` array. The Python program that printed it was a `MultiModalLLMCompletionProgram` whose `from_defaults` call included `verbose=True`.

```python
llm_program = MultiModalLLMCompletionProgram.from_defaults(
    output_cls=TickerList,
    image_documents=image_documents,
    prompt_template_str=prompt_template_str,
    multi_modal_llm=anthropic_mm_llm,
    verbose=True,
)
response = llm_program()  # printed "> Raw output: {" and the rest of the JSON
```